Distribution analysis in the `/explore-data` skill (data analyst plugin, Anthropic's knowledge-work-plugins repository) has Claude characterize each numeric column using six shapes:

- Normal: mean and median are close, bell-shaped.
- Skewed right: long tail of high values, common for revenue and session duration.
- Skewed left: long tail of low values, less common.
- Bimodal: two peaks, suggesting two distinct populations.
- Power law: few very large values and many small ones, common for user activity.
- Uniform: roughly equal frequency across the range, often synthetic or random.